**Quick check: most of the MCP servers in Claude for Healthcare are hosted, so I don't have to set them up myself?**

That's right. Anthropic's Claude for Healthcare plugin connects five hosted MCP (Model Context Protocol) servers through its `.mcp.json` file, with no setup:

- CMS Coverage
- ICD-10 Codes
- NPI Registry
- Clinical Trials
- PubMed

The exception is a sixth server, `fhir`, which is bundled with the plugin but local: it runs on your own machine instead of being hosted. Its documentation is in `servers/fhir/README.md`. That FHIR connector ships read-only by default, and the plugin overall is experimental and provided for evaluation against test or sandbox systems.